**I've written plenty of API wrappers, mostly in Python. Python should be fine for a helper script in claude-tag-plugins, yes?**

It isn't. Scripts in anthropics/claude-tag-plugins must be written in POSIX `sh` or `bash`, and they may depend on nothing beyond `curl` and `jq`. The repository's CONTRIBUTING.md sets two more requirements. Each script must be executable, which you arrange with `chmod +x`. Exit behavior is also prescribed: a script exits `0` when it succeeds and `1` on any request error or API error, and the error message goes to stderr. A Python wrapper would need rewriting as a shell script that meets these rules before it goes into a plugin's `scripts/` directory.